**`BetaManagedAgentsEventParamsUnion` holding a tool result (Go SDK, beta)**

`anthropic.BetaManagedAgentsEventParamsUnion` is the element type of the `Events` slice passed to `client.Beta.Sessions.Events.Send`. Setting its `OfUserCustomToolResult` variant makes the event a custom tool result for a Claude Managed Agents session, with `CustomToolUseID` naming the call and `Content` holding the output. Check `evaluated_permission` beforehand: confirm an `ask` before the tool runs, and neither run nor answer a `deny`.

```go
_, err = client.Beta.Sessions.Events.Send(ctx, session.ID, anthropic.BetaSessionEventSendParams{
    Events: []anthropic.BetaManagedAgentsEventParamsUnion{{
        OfUserCustomToolResult: &anthropic.BetaManagedAgentsUserCustomToolResultEventParams{
            CustomToolUseID: "sevt_abc123",
            Content: []anthropic.BetaManagedAgentsUserCustomToolResultEventParamsContentUnion{{
                OfText: &anthropic.BetaManagedAgentsTextBlockParam{Text: "All 42 tests passed."},
            }},
        },
    }},
})
```